`RoleDigest` must match the command from the Claude Console's **Connect storage** dialog when you deploy customer-owned Amazon S3 storage for Enterprise Frontier Safeguards (EFS, in beta) with CloudFormation. If you changed it and **Test setup** says Anthropic could not assume the verify role, check **Created time** on the successfully deployed stack's **Stack info** tab. When that time is your first deploy for this bucket, delete the stack, which leaves its bucket and KMS key behind. Delete that unused bucket and any failed stack bearing the name in the dialog's command, then run the dialog's command with the dialog's file.